# Worked Example: The bufo Character Pack

The claude-desktop-buddy desk pet, Anthropic's ESP32 example device for the Claude desktop apps, can show a custom GIF character. The character comes as a *character pack*: a folder with `manifest.json` and GIFs 96px wide. The repository's `characters/bufo/` is a working pack. A manifest looks like this:

```json
{
  "name": "bufo",
  "colors": {
    "body": "#6B8E23",
    "bg": "#000000",
    "text": "#FFFFFF",
    "textDim": "#808080",
    "ink": "#000000"
  },
  "states": {
    "sleep": "sleep.gif",
    "idle": ["idle_0.gif", "idle_1.gif", "idle_2.gif"],
    "busy": "busy.gif",
    "attention": "attention.gif",
    "celebrate": "celebrate.gif",
    "dizzy": "dizzy.gif",
    "heart": "heart.gif"
  }
}
```

There are three top-level keys. `name` labels the character, `colors` holds five hex values, and `states` assigns GIF files to the pet's seven states.

Six states here point to a single file, while `idle` lists three. Any state may take either form. With an array, the device moves to the next GIF each time a loop ends, which gives an idle activity carousel so that the home screen does not repeat one clip forever.

The screen is 135×240 in portrait orientation, and a 96px-wide GIF stays on it up to a height of about 140px. Crop close to the character, because transparent margins waste screen and make the sprite smaller. To resize, give `tools/prep_character.py` source GIFs of any dimensions; it outputs a 96px-wide set with the character at one scale across all states.

The finished folder has to come in under 1.8MB. For oversized files, the README suggests `gifsicle --lossy=80 -O3 --colors 64` and reports a typical reduction of 40–60%.